Placement of the elapsed-time clock, the running time shown to Claude so that it knows how long a task has taken, follows a fixed rule on the Claude API. The clock is appended as a new message after the newest user message. On models that accept a mid-conversation system message, it takes that form. The `system` prompt is never rewritten to hold the clock.